**A blocked workspace on Windows in Claude Desktop on 3P**

If the workspace is blocked on a Windows device running Claude Desktop in third-party inference mode (Claude Desktop on 3P), a cause to check is Windows security policy. That block appears among the six installation and setup symptoms covered by the troubleshooting guides, so an administrator can start with the matching guide. For help from an Anthropic representative, the administrator can export a diagnostic report from the app through **Help → Troubleshooting → Generate Diagnostic Report**, then **Export to file**.